**I maintain several MCP servers and need to plan upgrades. When can a Stable extension change underneath me?**

Only when a new core protocol revision is released. SEP-3392 (created 2026-09-25) fixes the behavior of a Stable Model Context Protocol (MCP) extension within a protocol revision, so core revisions are the points to plan around. When a protocol change does come, an Extension Maintainer approves it, as in the earlier stages.

To confirm that an extension is Stable, check that its specification is at `specification/stable/<name>` in its `ext-<area>` repository. Entering this stage requires a second Extensions Track SEP, following the one that an extension needs to enter Beta.